Code Review in Claude Code asks nothing of developers in the way of setup. After an admin has enabled it, reviews run automatically on new pull requests. Anthropic's guidance for developers, given in the October 15, 2026 general availability announcement, reads: "Once enabled, reviews run automatically on new PRs. No configuration needed."